A developer who wants aggregate answers from a spreadsheet export does not have to paste every row into a Claude API prompt. The alternative has two parts: an upload for the data and a code execution tool for working with it. Anthropic set that approach against in-context data in an August 19, 2026 measurement covering Claude Opus 5 and Claude Sonnet 5, with no prompt caching and a 4,000-token output cap. The upload went through the Files API, and the tool was `code_execution_20260120`.